**A single-permission service account for Claude on Google Cloud**

One permission, `aiplatform.endpoints.predict`, is all that belongs in the custom role of the dedicated service account used by Claude Code GitHub Actions on Google Cloud's Agent Platform. The workflow reaches that account through impersonation by a Workload Identity Pool. An attribute condition confines the pool to your repository, and its GitHub OpenID Connect (OIDC) provider uses the issuer `https://token.actions.githubusercontent.com`. Store the account's email address in the secret `GCP_SERVICE_ACCOUNT` and the provider's full resource name in `GCP_WORKLOAD_IDENTITY_PROVIDER`.